**Q: Do I have to keep checking the Console to notice that Claude API span export has broken, or is there some kind of alert?**

Email notifications exist for this. The admins of a Claude Console organization can get an email when an OpenTelemetry destination's deliveries keep failing, and when the API disables the destination. A destination is the OTLP endpoint that the Claude API sends spans to.

Admins can also get an email about configuration changes: when someone adds a destination, or changes where it sends data or what it sends.

The failure emails are useful because the API disables a destination once all deliveries have failed for 24 hours, or when the endpoint sends a `3xx` redirect. Spans dropped while a destination is disabled aren't sent later.